**Q: Suppose our documents say nothing about one element, but it's pretty obvious how these cases normally play out. What ends up in that cell?**

A marker that the evidence is missing. The `/claim-chart` skill in Anthropic's claude-for-legal `litigation-legal` plugin tells Claude not to extrapolate: if the evidence for an element isn't there, the cell is marked `needs-evidence` or `gap`, "never a guess." `needs-evidence` is a state used in patent claim charts, and `gap` is used in civil element charts. The skill's guardrails also bar closing a gap from web search, training data, or "how these cases usually go." Those rows then appear on the spreadsheet's `_gaps` sheet with what is still needed, and the gap or needs-evidence list is the skill's priority output.